**`jose` for Claude Code session tokens (Node.js)**

The `jose` library verifies the session token that Claude Code issues in self-hosted environments, a public beta on Team and Enterprise plans. `createRemoteJWKSet` loads Anthropic's public keys, and `jwtVerify` checks the JWT against the issuer, audience and algorithms you pass. Your own code handles the `sk-ant-cc-` prefix first and the `ccr:role` claim afterward. Set `EXPECTED_POOL_ID` to your environment ID. By default, tokens from sessions behind a self-hosted Agent Proxy can't be verified by your services.

```typescript
import { createRemoteJWKSet, jwtVerify } from "jose";

const JWKS = createRemoteJWKSet(
  new URL("https://api.anthropic.com/v1/code/.well-known/jwks.json")
);
const PREFIX = "sk-ant-cc-";
const EXPECTED_POOL_ID = "ccpool_...";

export async function verifySessionToken(raw: string) {
  if (!raw.startsWith(PREFIX)) {
    throw new Error("not a self-hosted runner session token");
  }
  const jwt = raw.slice(PREFIX.length);

  const { payload } = await jwtVerify(jwt, JWKS, {
    issuer: "ccr",
    audience: EXPECTED_POOL_ID,
    algorithms: ["ES256", "ES384", "ES512"],
  });

  if (payload["ccr:role"] !== "session_worker") {
    throw new Error("token is not a session_worker token");
  }
  return payload;
}
```